**An approval that spread further than expected**

During a database migration, Lucía approved a command for a helper in Claude Code and chose the option that lasts for the rest of the session. Later, Claude ran the same command in her main conversation without asking, and she had assumed the approval covered only the helper.

The helper was a background subagent, a delegated assistant that runs concurrently and surfaces every permission prompt in the main session. When someone answers one of those prompts with a choice that lasts beyond that one tool call, such as a grant for the rest of the session, Claude Code applies the answer to the whole session, including the main conversation.

If Lucía doesn't want that reach, she avoids the lasting choice and answers for the single call. Pressing Esc denies that one tool call without stopping the subagent.